**Lab exercise: plan an inventory agent that thinks between tool calls**

*Goal.* Sketch a small stock-checking agent on the Claude Messages API with Claude Opus 5.6 (`claude-opus-5-6`) and `thinking={"type": "adaptive"}`. Thinking is the scratch work that Claude does apart from its answer. It combines with a single tool call or with a chain of them.

*Step 1: trace a turn.* A user asks whether an order can ship today. Write down where Claude could reason: before it looks up stock, after the result, and before a second lookup. Don't force a tool call, because a forced tool call skips thinking or returns an error.

*Step 2: return the blocks.* After each response, append all of its content in Python:

```python
messages.append({"role": "assistant", "content": response.content})
```

Thinking blocks are required when you return tool results. Leave them exactly as received, empty ones included, so that the reasoning carries into later turns.

*Step 3: consider an edit.* Suppose you add a tool halfway through the conversation. Preserved thinking is the group of checks that determines whether Claude can use returned blocks from earlier turns. Edits to tools, the system prompt or earlier messages can invalidate later thinking blocks, so confirm that an edit is safe before you make it.

*Step 4: tune the spend.* If simple lookups run slow or cost too much, lower effort, the control over how many tokens Claude puts into a response. If hard orders get shallow answers, raise it. Either change keeps the agent on the same model.